**Q: I've written plenty of middleware. In a Claude Code mod, what are my options once a hook receives an event?**

The tutorial mod `first-mod`, a JavaScript plugin for Claude Code v2.1.287 or later, shows three patterns. In each, `e` is the event's input and `next` passes the event to the other mods and then to Claude Code.

**Observe**: return `next(e)` so things proceed as usual. The `session.start` and `tool.call` hooks work this way.

**Answer**: return the hook's own result and never call `next`.

```javascript
on('command.run', { command: 'tally' }, async () => {
  return { text: 'Claude has made ' + calls + ' tool calls since this mod loaded' }
})
```

**Rewrite**: call `next` with a modified copy of `e`.

```javascript
on('ui.render', { component: 'Spinner' }, async ($, e, next) => {
  return next({ ...e, props: { ...e.props, suffix: ' · tool calls: ' + calls + '…' } })
})
```

The variable `calls` is the mod's tool call counter.